A marathon organizer's results API is in Go and its registration system is in Java. Both will ask Claude Opus 4.6 for short runner messages, and the developer doesn't want AWS keys written into either codebase.

The Anthropic Go and Java SDKs both reach Amazon Bedrock's `bedrock-runtime` endpoint using the default AWS credential provider chain. Go imports `github.com/anthropics/anthropic-sdk-go/bedrock` and hands an option to the client:

```go
client := anthropic.NewClient(
	bedrock.WithLoadDefaultConfig(context.Background()),
)
```

Java imports `com.anthropic.bedrock.backends.BedrockBackend` and sets it as the backend:

```java
AnthropicClient client = AnthropicOkHttpClient.builder()
    .backend(BedrockBackend.fromEnv())
    .build();
```

For the US regional endpoint (CRIS), each request names `us.anthropic.claude-opus-4-6-v1`: in the `Model` field of `anthropic.MessageNewParams` in Go, and through `.model(...)` on `MessageCreateParams.builder()` in Java. Requests go to a region that `us.` covers, such as `us-west-2`. Both SDKs need pinning, since models numbered 4.6 or lower don't support API version `2026-10-21` on Bedrock.